**Claude across languages and media types in moderation**

Claude covers two kinds of variety in user-generated content. On the language side, it classifies content in various languages with no need for separate models or extensive translation processes, which streamlines moderation for global customer bases. On the media side, it analyzes and interprets both text and images, making it useful in environments where different media types have to be evaluated together.